The largest line in Ahmed's per-Project spend report has no Project attached, and he suspects a bug in his query. He is a budget owner at a Claude Enterprise organization, calling the Claude API's Get Cost By Dimension endpoint (`GET /v1/organizations/analytics/cost`, in beta, header `anthropic-beta: analytics-usage-cost-2026-08-24`).

The `claude_project_id` field, the ID of the claude.ai Project the usage ran in, is null unless `claude_project_id` is in `group_by[]`. With that grouping in place, it is still null for:

- usage outside a Project
- products that do not record a Project
- most usage from before Project IDs were captured
- some usage that had no Project assigned when it ran

A null value therefore does not show that the work happened outside a Project. Ahmed labels that line "unassigned" in his report. The dimension is available to Claude Enterprise organizations only.